Hannelore owns a shared Terraform configuration that other teams read from. It checks how much effort an agent's model is set to use and publishes that value for downstream projects. She is moving from the first release of Anthropic's provider to the second.

Anthropic Terraform provider 0.2.0 (2026-12-15) turned string settings such as `effort = "high"` into objects such as `effort = { high = {} }`. Expressions and outputs that read one of these values must be edited too. A string comparison becomes a null check:

```hcl
# 0.1.0
model.effort == "high"

# 0.2.0
model.effort.high != null
```

Her output needs attention as well. An output that passes such a value on changes type from a string to an object, and configurations that read it through `terraform_remote_state` will see the new type. Hannelore tells the downstream teams before she upgrades from 0.1.0.